Dmitri's logistics app gives Claude a tool that books a courier. His results start with strings like "DONE:" or "BROKEN:" so that the outcome of each call is visible, and he would prefer a structured field.

The Claude Messages API (`POST /v1/messages`) has one. A `tool_result` block, which answers a `tool_use` block by its ID, takes an optional `status` that gives the state of the tool call after that result. `"completed"` and `"failed"` both end the call, and `"failed"` means the same as `is_error: true`. The third value, `"running"`, keeps the call open. It works only for a custom tool that the request defines and that the model called directly, and the request must declare the `wait_20261101` tool. Dmitri cannot send `status` and `is_error` together.

```json
{
  "type": "tool_result",
  "tool_use_id": "TOOL_USE_ID",
  "status": "failed",
  "content": "No courier covers this postcode."
}
```